Confirmation with the probe is needed before treating certain diff flags in a multi-model Claude API conversation as real prefix breaks. With per-model `system` or `tools`, the first switch gets flagged, and so does a return replaying the other model's new thinking blocks, although the API may accept both. The cause is that the diff script can't tell which models read each other's blocks. Its one pass is a round trip that restores the original text after visiting a model, identified by Claude API ID, that skips the prefix check. The script is `prefix_diff.py`.